One merchant on a storefront builder reports that the product-description writer keeps failing, while hundreds of other merchants use it without trouble. The builder calls the Claude API and sends each merchant's user profile ID, the `uprof_` identifier for that end customer, on inference requests.

A failure limited to one customer is consistent with an enforcement action. On Claude Platform, an enforcement action is a restriction or a ban that Anthropic places on a user profile. For as long as the action is open, Anthropic can refuse some or all inference requests that carry that profile's ID. Requests from the platform's other end customers aren't affected, which matches what the developer sees. To check, he retrieves the merchant's profile with `GET /v1/user_profiles/{id}` and reads its `enforcement_status` and `enforcement_actions` fields.